A customer's access token and a sign-in connection's access token both come from `auth.claude.com` in Claude Platform OAuth, a beta service, but they differ in what they can bill. A connection is the record of a link to your app. When it ties a customer's Claude organization to one of your user profiles, its access token can bill that customer alone. When it is a sign-in connection, which ties a person's Claude account to your app, its access token can't bill anyone.